**Why blocked files can still appear in Claude Code search output**

Running `grep -r` or `find` in Bash over a directory that holds blocked files will show those files in the output, and the built-in Grep and Glob tools filter them only on a best-effort basis. The block does apply to Claude's built-in file tools. It can also reach recognized Bash file commands such as `cat` and `head` given a blocked path as an argument, as well as redirection targets such as `< file`. This is the coverage of Claude Code's `Read` deny rules, set in `permissions.deny`.